**My code treats anything but 200 as a failure, and it's flagging my push to Claude's `/v1/oauth/par` endpoint. What does success look like, and how long is the result good for?**

A successful pushed authorization request (PAR) to `https://auth.claude.com/v1/oauth/par` returns HTTP 201, so a strict check for 200 will reject a good response. In Sign in with Claude (beta), the body looks like this:

```json
{
  "request_uri": "urn:ietf:params:oauth:request_uri:EXAMPLE",
  "expires_in": 600
}
```

The `request_uri` is what the browser carries to the authorization page, alongside your client ID, in place of the values you pushed. It stays valid for 600 seconds, as `expires_in` reports. Update your status check to accept 201, then read `request_uri` from the JSON.